# Forum thread: "My app still runs Claude Sonnet 3.7. What about 5.6?"

**Original post.** I maintain a small Python tool that edits Markdown docs with the text editor tool and runs snippets with code execution. It calls Claude through a regional endpoint on Google Cloud. What tool and endpoint changes does Claude Sonnet 5.6 need?

**Accepted answer.** Follow the migration steps for Claude Sonnet 4, which also cover older Sonnet models such as 3.7. These four items, among others, touch your setup.

*Text editor.* Claude Sonnet 5.6 takes one version, `text_editor_20250728`, and the tool's name must be `str_replace_based_edit_tool`. Delete whatever you wrote to handle `undo_edit`. Since you run code, move to `code_execution_20260521` as well.

*Endpoint.* On Claude Models on Google Cloud (Google managed), Claude Sonnet 5.6 isn't served from regional endpoints. Switch to a global or multi-region endpoint. Code from Claude Sonnet 4.6, Claude Sonnet 4.5 and Claude Haiku 4.5 faces the same move.

*Stop reasons.* A stop reason tells you why a response ended. If a response fills the context window, Claude Sonnet 5.6 ends it with `model_context_window_exceeded`. Long editing sessions are where you'd meet it, so add a branch for that value in your stop-reason handler.

*Schemas.* If you adopt strict tools or structured outputs, keep to real JSON Schema keywords, because most others trigger a 400 error.

**Follow-up from the poster.** One of my tool fields is an integer marked `nullable`. How do I keep that once the tool is strict?

**Reply.** `nullable` is one of the nonstandard keywords. Express the same idea with `anyOf`, listing your integer schema next to a null type:

```json
{ "anyOf": [{ "type": "integer" }, { "type": "null" }] }
```